**I'm building an internal dashboard of restricted and banned end customers from user profile data. We're on Claude Platform on AWS, so will it be complete?**

You can't assume so. On Claude Platform on AWS, the enforcement fields `enforcement_status` and `enforcement_actions` shouldn't be relied on to report actions. An action is a restriction or a ban that Anthropic has placed on a user profile.

Either outcome is possible there while an action is open. The profile may show the action, or it may show `enforcement_status` as `unrestricted` with an empty `enforcement_actions` list. A dashboard built on those fields can therefore miss affected customers, so a clean row isn't proof that nothing is open. While an action is open, Anthropic can refuse some or all inference requests carrying that profile's ID.